**What happens to customers if the old workspace is archived mid-move?**

*A teammate archived our earlier default workspace before we finished migrating. I figured that retrying refreshes is harmless. Right?*

Wrong: stop refreshing that workspace's customers at once. In Linked billing (beta), the default workspace is where requests with customers' own access tokens run, and the effect of archiving it too soon depends on the customer.

For a customer with a refresh token, refreshes get `invalid_grant` until you choose a new default workspace. After you choose one, a refresh ends the connection.

For a customer without a refresh token, the access token stops working within a few minutes. That customer stays linked after you choose a new default workspace.